The Spend Limits API is an administrative API for Claude Enterprise organizations. With it, an admin can set a spend limit on each member, see where each member's limit is inherited from, and review members' requests for a higher limit, approving or denying each one. Its job is control over limits. Reporting is handled elsewhere: per-user and time-bucketed usage and cost data come from the Analytics APIs or the Usage and Cost Analytics API.